A Google Cloud project, a workspace ID and a token from `gcloud auth application-default print-access-token` are the ingredients for hiding a finished dream, the memory-reorganizing job in Claude's research-preview Dreams API. Project and workspace come before `/invoke/` in the path, with the location set to `global`.

```bash
curl https://claude.googleapis.com/v1/projects/$ANTHROPIC_GOOGLE_CLOUD_PROJECT/locations/global/workspaces/$ANTHROPIC_GOOGLE_CLOUD_WORKSPACE_ID/invoke/v1/dreams/$DREAM_ID/archive \
    -X POST \
    -H 'Content-Length: 0' \
    -H 'anthropic-version: 2026-10-21' \
    -H 'anthropic-beta: dreaming-2026-04-21' \
    -H "Authorization: Bearer $(gcloud auth application-default print-access-token)"
```

The command is the Google Cloud (Anthropic managed) version of Archive a Dream, which has no undo.